**Why Claude Science sometimes checks in before starting**

Some analyses take a long time, and some depend on a decision that the user should make instead of Claude. In either case, a person using Claude Science, the plugins and interactive viewers that run inside Claude, may find that Claude presents something for review first. What appears is called a plan. Its two triggers are lengthy work ahead and a choice that is the user's to make, and Claude may or may not display one in a given chat.